**Questions CISOs raise about agentic AI, with Jason Clinton's answers**

These answers come from "Zero risk isn't the job: a CISO's guide to agentic AI" by Anthropic's Deputy CISO.

*Does governance make security the bottleneck when the board wants speed?*
Clinton says it doesn't have to. Anthropic's own Governance, Risk, and Compliance (GRC) teams run agents, for instance to handle security-questionnaire responses and to read vendor questionnaire responses and subprocessor-change notifications, flagging those Anthropic should object to.

*Is a tool built by a non-engineer shadow adoption?*
Not when security can see it. Non-engineers built Anthropic's GRC agents with Claude Code, on an internal platform for hosting business apps. In Clinton's view most shadow adoption begins when the sanctioned path is slow and people route around security.

*Can careful prompts and scaffolding serve as controls?*
He advises against leaning on them. More intelligent models gain degrees of freedom and make elaborate scaffolds with meticulous prompts obsolete, so these get cut out of future generations of internal applications and the control point goes with them. A program should target where the model will be in six months.

*Are high-autonomy agents still hypothetical?*
Agents that hold their own accounts and run multi-day workstreams already operate at Anthropic and other organizations with tools like Claude Tag. Clinton would govern them as people are governed: identity, least privilege, monitoring, and an insider-risk program able to respond in minutes. Practicing on low-risk agents now prepares an organization to approve high-autonomy cases.

*Why not wait until the risk is gone?*
"Waiting for zero risk means waiting forever," he writes. The web is adversarial and models are evolving fast, so he expects organizations that size and accept the risk now to get the advantage. The controls, attestations and white papers behind the guide are at trust.anthropic.com.